Mono 16kHz PCM audio, mixed into one stream and sent at 20ms intervals, is what the Zoom plugin's example configuration requests from Zoom RTMS. The plugin is partner-built and lives in Anthropic's knowledge-work-plugins repository. Most of these choices are written as numeric codes: 1 selects RTP as the content type, 16kHz as the sample rate, mono as the channel setting, L16/PCM as the codec and mixed as the data option. They appear with `send_rate: 20` under the `audio` key of `mediaParams`, the object that configures every media type.

```javascript
audio: {
  content_type: 1,  // RTP
  sample_rate: 1,   // 16kHz
  channel: 1,       // Mono
  codec: 1,         // L16 (PCM)
  data_opt: 1,      // Mixed stream
  send_rate: 20
}
```